An example that switches off web search for a Claude agent does not work once pasted into a theater box-office system. The PHP developer compares it character by character with Anthropic's version and finds no difference:

```php
use Anthropic\Beta\Agents\BetaManagedAgentsWebSearchToolConfigParams;

$config = BetaManagedAgentsWebSearchToolConfigParams::with(enabled: false);
```

The thing to check is the installed version of `anthropic-ai/sdk`. Anthropic's PHP examples for Claude Managed Agents need PHP SDK 1.0.0 or later. The `::with()` calls in them build typed parameter objects, and versions before 1.0.0 require a `type:` argument on most of those calls. The line above passes none, so it is written for 1.0.0 onward.

Moving the box-office project to PHP SDK 1.0.0 or newer lets the examples be used as written. If an older release has to stay, the right `type:` values should be looked up in the PHP SDK repository rather than guessed.